At a translation agency, the project-lead agent on Claude Managed Agents already delegates to a proofreader agent. The developer now wants workflow runs to use the proofreader as well and wonders where to say so.

The Anthropic Terraform provider keeps two lists inside the `multiagent_20261001` object of an agent's `multiagent` argument. `subagents.enabled.predefined_agents` names the agents that this agent can delegate to. `workflows.enabled.predefined_agents` names the agents that a workflow can use. The two settings share one shape, so she repeats the entry on the lead's `anthropic_beta_agent` resource (a type that calls a beta API):

```hcl
multiagent = {
  multiagent_20261001 = {
    subagents = { enabled = { predefined_agents = [
      { agent = { id = anthropic_beta_agent.proofreader.id, version = anthropic_beta_agent.proofreader.version } }
    ] } }
    workflows = { enabled = { predefined_agents = [
      { agent = { id = anthropic_beta_agent.proofreader.id, version = anthropic_beta_agent.proofreader.version } }
    ] } }
  }
}
```